`SDKChatMessageType_To_All` is the message type that the Zoom plugin's Windows Meeting SDK chat example (in Anthropic's knowledge-work-plugins repository) uses for chat addressed to the whole meeting. It is passed to `SetMessageType` on the `IChatMsgInfoBuilder`, the SDK's message builder, and paired with `SetReceiver(0)`, because a receiver value of 0 means everyone. The example's `sendMessageToAll` function sets both before building and sending.

```cpp
builder->SetContent(message);
builder->SetReceiver(0);  // 0 = everyone
builder->SetMessageType(SDKChatMessageType_To_All);
```